**We use Claude at work and I'd like to tag all our projects from a script. Is that open to everyone?**

No. Update Project Tags (`POST /v1/organizations/apps/projects/{claude_project_id}/tags`) belongs to the Admin API for project tags, which is a beta feature for eligible Claude Enterprise organizations. If your organization doesn't have access to project tags, the request comes back as `404`.

Having access also doesn't mean that every project qualifies, because not every project can have tags. Plan your script on the assumption that some projects in the organization can't be tagged.